The saas-msa-review skill in Anthropic's commercial-legal plugin tells Claude to look under `## Playbook`, in the matching sales or purchasing side, for a `SaaS positions` section. There the team records its positions on auto-renewal notice windows, acceptable price escalators, data export rights, SLA thresholds, subprocessor approval rights and deprecation notice. The skill ships with no defaults for these terms, on the reasoning that the right numbers vary by deal size, vendor leverage and the team's risk tolerance.